`.claude/hooks/steer.sh` is an example Claude Code hook from Anthropic's GitHub repository anthropics/cwc-long-running-agents, a collection of primitives for long-running agents. The hook works with a file called `./STEER.md`. It surfaces that file's content to the agent a single time and then clears it, so the same text is not shown to the agent again.